**Do all my calls need the linked billing beta header?**

*Reviewing our client wrapper. Should the beta header go on every Claude API request or just some? And what happens when it's missing?*

Only requests that send `billing_policy` need it. The value is `user-profiles-billing-2026-10-01`, the beta header for Claude Platform linked billing. Send `billing_policy` without it and the Claude API answers `400 invalid_request_error` with no error code; add the header to fix that.

If the 400 persists with the header in place, inspect the object itself. A `billing_policy` that has a missing or invalid field gets the same status and type, again with no code, and needs correcting. Linked billing is part of a beta service, so parameters and behavior can change.